A spend limit object is the element type of the `data` array returned by `GET /v1/organizations/spend_limits`, a beta Claude API endpoint that needs `spend-limit-reads-2026-09-26` in the `anthropic-beta` header. Its `type` is always `spend_limit`, and its `id` is a unique tagged ID of the form `spl_...`. The object also has `amount`, `auto_raise`, `currency`, `is_enabled`, `period` and `scope`. Two RFC 3339 datetimes complete it: `created_at` records when the limit was created, and `updated_at` records when it was last modified.